The `tres-invoice-bill-matching` skill, in the TRES Finance plugin for Claude Code, ranks its fallback invoice and bill candidates client-side using three criteria in order. Amount proximity comes first. Date proximity comes second, with preference for the most recent bill or invoice before the transaction. Name hits in the output of the `freeText` filter come third. The candidates are the results of `erpInvoices` or `erpBills`, queried when a transaction hash yields no backend invoice suggestions or when a bill is sought.